Yuki keeps her dotfiles in a repository and wants to record which model should review Claude's plans. She isn't sure whether to write a short family name or an exact version, and she wonders whether Haiku 4.5 could do the reviewing.

In Claude Code, that reviewing model is the advisor, a deprecated tool that Claude consults at key moments. It accepts the aliases `fable`, `opus` and `sonnet`, each of which resolves to Claude Code's default version for that model family:

```json
{
  "advisorModel": "opus"
}
```

To name a specific version, she can pass a full model ID such as `claude-opus-5-5` or `claude-haiku-5-5`. Haiku 4.5 works in one direction only: as a main model it can call the advisor, but it can't act as one. Haiku 5.5 can, on Claude Code v2.1.293 or later, when it ranks at or above the main model.